**"Absolute numbers first" in eval reports**

"Absolute numbers first" is the ordering rule for performance figures in an eval report on a Claude application. Every variant (a model, prompt or configuration being compared) gets its cost and latency listed beside its quality score, and the actual values lead. Laid out like this, the quality-vs-cost and quality-vs-latency trade-offs appear in the report itself, where a quality-only table would leave them implied.